**Why a service connected on claude.ai may not show up in Claude Code**

Connecting a service under Settings → Connectors on claude.ai isn't enough by itself to make it appear in Claude Code. The automatic appearance depends on how Claude Code is currently authenticated, and the connection has to be made on the same account. When Claude Code refuses a local OAuth sign-in for an Anthropic-hosted Model Context Protocol (MCP) server, its message names the command involved, `claude auth login`. The active authentication method that makes the connector appear is a claude.ai subscription login.